**Q: I'm writing an MCP client SDK with webhook support. My plan was a simple string parameter where developers type in their own signing secret. Good idea?**

That design goes against the guidance. The Model Context Protocol (MCP) Events extension (SEP-3415, created 2026-10-05, status Final) says that client SDKs SHOULD generate the webhook `delivery.secret` for the application, and SHOULD NOT expose an interface that encourages hand-picked values.

Your SDK should therefore create the HMAC signing secret itself and place it in the `events/subscribe` request. The server never generates it. The value MUST be the prefix `whsec_` followed by the base64 encoding of 24 to 64 random bytes, and servers MUST reject anything else with `InvalidParams`.